**Q: I assumed the Claude Admin API's invite list only shows invitations nobody has answered yet. Can I just loop over it in Python and delete everything to clear the outstanding ones?**

Look at the status first, because the list is wider than that. `client.organization.invites.list` returns pending, accepted, and expired invites. Print each one's `status`, choose the invite you mean, then pass its ID to `client.organization.invites.delete`:

```python
import anthropic

client = anthropic.Anthropic()

for invite in client.organization.invites.list(limit=10):
    print(f"{invite.id}: {invite.email} ({invite.status})")

deleted_invite = client.organization.invites.delete("invite_015gWxHNr6h6TdRPZTmuCGnn")
print(f"id: {deleted_invite.id}")
```

Iteration pulls in more pages automatically, so a delete-everything loop would also reach well beyond the first ten invites.